**Questions and answers: high eval scores that the model did not earn**

*Our eval of a Claude API application scores well. Could the number still be misleading?*
Yes. A case can be passed without doing the task in at least three ways: by exploiting surface patterns, by reading a leaked answer, or by recalling the answer from memory.

*What are surface patterns, and how are they detected?*
They are annotation artifacts: regularities such as question length, keywords or the order of the options that point to the label without the task being solved. Run a trivial baseline, such as a no-op or one that always picks the majority class. When that baseline lands well above chance, part of what the eval measures is the artifact.

*We never put the answer in the question. Can it still leak?*
Label leakage covers everything visible to the model, not only the question. Search for the expected answer, and for near-paraphrases of it, in the prompt, the few-shot examples, the system message, each tool description and any file the agent can read. Few-shot setups built by copy-pasting from the golden set (the collection of reference answers) are a common origin.

*Our cases test retrieval. Why would memory matter?*
When a case asks about a real, named entity, the model may answer from parametric memory, meaning knowledge it already holds without looking anything up. The case then passes although the intent was to test retrieval or tool use.

*What is the remedy for that?*
If the goal is to learn whether the model can do the work, choose subjects obscure enough, or synthetic enough, that recall alone does not produce the answer.